**When I pull up an invite through the Claude API, can I see who it's for, what role it carries and where it stands?**

Yes. The example response of Get Invite (`GET /v1/organizations/invites/{invite_id}`, one of the Claude API's beta organization endpoints) includes these fields, excerpted here:

```json
{
  "email": "user@example.com",
  "rbac_group_ids": [
    "string"
  ],
  "role": "admin",
  "status": "pending"
}
```

The `email` field holds an email address, `role` is `"admin"` and `status` is `"pending"` in this sample. `rbac_group_ids` is an array of strings, so parse it as a list even when it has one element. The values shown belong to the example invite, and `"string"` is a placeholder.